**Glossary of identifiers met when scripting Message Batches in Python**

The entries below apply to the Anthropic Python SDK and Claude's Message Batches API (`POST /v1/messages/batches`), which processes Messages API requests asynchronously.

**`cache_control`.** This field marks a text block for prompt caching. Anthropic's cached-batch example sets it to `{"type": "ephemeral"}` on one block only: the large shared document, which is the second of two blocks in a list called `shared_system`. The first block, the instruction `"You are a literary analyst."`, is unmarked.

**`"canceling"`.** This is the `processing_status` on the batch object returned by `client.messages.batches.cancel(message_batch.id)`. Anthropic's example passes that method the batch ID and no other argument.

**`custom_id`.** The developer assigns this label to each request, and the corresponding result carries it back as `result.custom_id`. Anthropic's example uses it as the key of a `results` dict, then prints `sorted(results.items())` so that the lines are ordered by ID.

**`data`.** On a page object such as `first_page`, obtained from a `list()` call, this attribute holds the items of that page alone. It is the wrong thing to index when all items are wanted, because looping over the `list()` return value is what crosses pages automatically.

**`has_next_page()`, `get_next_page()`, `next_page_info()`.** These three methods of the page object give manual control over pagination, as in `first_page.has_next_page()`.

**`last_id`.** This attribute, read as `first_page.last_id`, is the pagination cursor.